**Refactoring walkthrough: one helper for both halves of a tool exchange**

A Python program on the Claude API asks Claude Opus 5.6 about the weather in two requests. The first yields a `get_weather` call, possibly preceded by thinking. The second returns the tool's output. Both requests use the same model, token limit, thinking setting and tool list, so those arguments can live in one function.

```python
import anthropic

client = anthropic.Anthropic()

weather_tool = {
    "name": "get_weather",
    "description": "Get the current weather for a location.",
    "input_schema": {
        "type": "object",
        "properties": {"location": {"type": "string", "description": "The city name."}},
        "required": ["location"],
    },
}

def ask(messages):
    return client.messages.create(
        model="claude-opus-5-6",
        max_tokens=16000,
        thinking={"type": "adaptive", "display": "summarized"},
        tools=[weather_tool],
        messages=messages,
    )

first = {"role": "user", "content": "What's the weather in Paris?"}
response = ask([first])

tool_results = [
    {"type": "tool_result", "tool_use_id": block.id,
     "content": "Current temperature: 72°F"}
    for block in response.content
    if block.type == "tool_use"
]

continuation = ask([
    first,
    {"role": "assistant", "content": response.content},
    {"role": "user", "content": tool_results},
])

for block in continuation.content:
    if block.type == "text":
        print(block.text)
```

Only `messages` differs between the calls. The second list has three entries in a fixed order: the original question, the assistant's content, and a `user` message holding the results.

Filtering is safe in two places. The comprehension selects `tool_use` blocks so that each one receives a `tool_result` whose `tool_use_id` is the call's `id`, and the last loop selects `text` blocks for display. The assistant entry is never filtered, because any `thinking` blocks from that last assistant message must reach the API again unchanged.

The `adaptive` type lets Claude decide when to think, and `summarized` makes each `thinking` block return a summary.